Before committing to a model for a banking assistant, a startup's technical lead wants to know how another finance team made the choice. At Rocket Money, Aaron Dignan (VP of Product & AI) and Chase Adams (VP of AI Engineering) ran their own internal tests across models for Rowan, the company's financial agent. They came with unusual experience: they had spent years building an AI automation platform together, which meant writing integrations for every major model and learning how each behaved. In their tests, Claude's approach to agentic engineering kept producing the highest quality output and reliability. Adams's turning point was Opus 4.5, which could complete complex tasks in a single pass. The pace of improvement, the consistency and a philosophy matching their own settled the choice on Claude.